**Choosing the `Resource` value for telemetry export permissions**

Creating, reading, listing, updating, deleting or testing a telemetry destination on Claude Platform on AWS, and listing the workspaces attached to one, all happen at account level. Write `Resource: "*"` for them, since a workspace ARN is without effect. The seven matching actions are `ListAccountTelemetryDestinationWorkspaces`, `TestAccountTelemetryDestination`, `DeleteAccountTelemetryDestination`, `UpdateAccountTelemetryDestination`, `ListAccountTelemetryDestinations`, `GetAccountTelemetryDestination` and `CreateAccountTelemetryDestination`. They are part of a set of nine, and the two without `Account` in their names are the exceptions to account scope.